Steadily rising cache reads, small cache writes and a short uncached tail indicate that prompt caching is working in a multi-turn Claude API loop. Reads (`cache_read_input_tokens`) should span all earlier content. Writes (`cache_creation_input_tokens`) should approximate the last assistant reply together with the new input. Full-price tokens (`input_tokens`) should include only what follows the final `cache_control` breakpoint. Together these three `usage` readings form the healthy-loop signature.